**What values show up in `error.type` when a model call fails?**

On the `anthropic.model_request` span, which the Claude API emits through OpenTelemetry for each run of a model in Messages API requests and Managed Agents sessions, `error.type` is a string set when the model request failed. Normally it is the error type, with `rate_limit_error` as an example. A failure that came without any error response is recorded as `api_error`. The advisor tool follows a different rule: the attribute holds the `error_code` from the tool's error result. An alert that matches only API error types can therefore miss advisor failures.